**The 500-reply stop no longer bounds every turn**

The stop at 500 model replies doesn't apply to a turn that calls sandbox or custom tools in self-hosted Claude Managed Agents 0.20.0. Such a turn can run without a limit, which lets an agent spend more than it did on 0.18.0. Give every unattended session a session budget. The budget's amount is in cents, so "500" means $5.